Dr. Peter McCaffrey, Chief Digital and AI Officer at the University of Texas Medical Branch (UTMB), called the heart failure findings from Qualified Health's Claude-powered screening platform "a great example of AI actively augmenting the clinical workforce." He said it is well known that many patients with heart failure can benefit from improved pharmacologic management. In his words, however, "examining this adherence and medication practice across a population just isn't feasible; we don't have the clinician bandwidth for that."